**Q: Where's the Claude monthly recap on the web? Can't find it.**

In the new Settings layout on the web, the path is Settings > Wellbeing > Reflect. Open Settings, go to Wellbeing, then choose Reflect. The monthly recap is Claude's view of how you work with it each month. If nothing appears there, check eligibility. The recap is available on Free, Pro, Max, and Ultra plans with memory turned on, and it is not offered on Team or Enterprise plans. Anthropic's changelog also described the recap as rolling out, which meant that some accounts might not have it yet.